So that its questions fit the project at hand, a Claude Code slash command can inspect the current state before prompting. Example scripts for language, frameworks and available tools run inline through the slash command's bash execution syntax:

```markdown
- Current language: !`detect-language.sh`
```

The command then calls AskUserQuestion, the tool that asks users to choose among options, with questions relevant to the detected context. Its example frontmatter is `allowed-tools: AskUserQuestion, Bash, Read`. In `interactive-commands.md`, a reference in the plugin-dev plugin's command-development skill (anthropics/claude-plugins-official), this pattern is named Dynamic Options Based on Context.